**Q: My manager claims every Claude upgrade is both cheaper and better. True?**

Not quite. On Anthropic's coding benchmarks, no upgrade within a model family solved fewer tasks, and most lowered the cost per solved task. Two went the other way on price. On SWE-bench Pro problems, Claude Opus 5 cost more per solved task than Claude Opus 4.8, and Claude Fable 5.2 at `high` effort cost more than Claude Fable 5.1. Both newer models also solved more problems.

Research work gave the opposite trade. On a research benchmark, DeepResearch Bench II, Claude Fable 5.2 was cheaper per task than Claude Fable 5.1 at every effort level, yet it scored lower. Test the newer model on your own tasks before switching.